Mergers and the advisors for a company in transactions are the subject of three tools in a Claude marketplace plugin offering S&P Global data. Advisors correspond to `get_advisors_for_company_in_transactions`. Mergers have two tools: `get_mergers_from_identifiers` and `get_merger_info_from_transaction_id`, the latter named for a transaction ID. The plugin that lists all three is S&P - Deterministic Retrieval.